How well do you understand the task that Claude will handle? For a developer building with the Claude API, the answer to that question settles the choice between two strategies. Knowing the exact steps points to a workflow, meaning calls to Claude in a predetermined series. Being unsure what task or task parameters Claude will receive points to an agent, meaning Claude gets a goal and tools and finds the way to complete it.